**Can I tell Claude up front how many tokens it has for a whole agent job, so it plans around that?**

Yes. Task budgets, a beta feature of the Claude API, do this. You give Claude a token allowance for a full agentic loop, meaning everything it does in response to one user message that carries no tool results. The allowance covers thinking, tool calls, tool results, and output together.

A supported model, such as `claude-opus-5-6`, receives a running countdown of the tokens left. It uses that number to decide which work to do first and to finish gracefully as the allowance is used up. The budget is advisory: it is a signal that helps the model regulate itself on long agentic tasks.